A consultant juggles six client repositories. She opens the list of past Claude Code sessions, sees only the ones for the folder she is in, and needs yesterday's session from another client's project.

This is the default that Claude Code 2.1.108 introduced: the `/resume` picker shows sessions from the current directory. Pressing `Ctrl+A` in the picker shows all projects, which brings up the session she wants.

The same release helps when something goes wrong during her day, through three changes to error messages. Server rate limits are now distinguished from plan usage limits, so she can tell which of the two stopped her. Errors in the 5xx range and 529 errors show a link to status.claude.com. When she mistypes a slash command, the message for the unknown command suggests the closest match.